The toggle on a Claude plugin's page turns that installed plugin off in claude.ai or the Claude desktop app, and opening the plugin and turning it on again re-enables it. Some pages have no toggle, and there the plugin's menu is the way to turn it off. One exception applies on a page with no toggle: a plugin you added yourself from a marketplace or Anthropic's directory can't be turned off from its menu, so remove it and add it again later. On Team and Enterprise plans, a plugin your organization marks as required can't be turned off.